**I've been advising on tax for twenty years and I don't act on an answer I can't trace. My understanding is that Revax cites the actual legislation and case law behind what it says. Correct?**

Yes, that matches what Revax claims. Revax, the AI tax research assistant available to Claude through its MCP, says its answers are fully researched and come with citations to the underlying legislation, case law and guidance. It describes two foundations for those answers: authoritative sources and your firm's own knowledge base. By Revax's account, then, a response can draw on your practice's internal material as well as outside authorities, with citations pointing to the law and guidance underneath.